**The step an Owner skips when the engineer brings certificates**

When the engineer deploying a Claude Enterprise MCP tunnel supplies their own certificates, the Owner can leave out one token entirely. In the other case the Owner must create it, aware that its holder gains the power to add a certificate authority (CA) to the tunnel or revoke one. Its value appears only once, and it expires after 1 day unless 7 days was chosen under **Expires in**. This is the setup token, found under **Setup tokens**.